Hookify rules, the pattern-and-message files used by Anthropic's hookify plugin, need no restart. A newly created rule takes effect on the very next tool use. The hookify README suggests checking this right away: after `/hookify Warn me when I use rm -rf commands`, the user asks Claude to run a command that should trigger the rule.

```
Run rm -rf /tmp/test
```

The warning message should show up immediately. Enabling or disabling a rule also works without restarting.